**Surely the top coding-benchmark results needed a big set of custom agent tools?**

Not in the case Anthropic cites. In late 2024, Claude 3.5 Sonnet reached 49% on the SWE-bench Verified benchmark, which was then state of the art, with only two tools: a bash tool and a text editor tool for viewing, creating and editing files.

Anthropic pointed to that result in its April 2026 article on agent harness design when advising teams to build applications with tools Claude understands well. The article noted that bash wasn't designed for building agents, but that it is a tool Claude knows how to use and gets better at using over time.